The `headers` map of a Claude API telemetry destination, which lists request headers sent with each delivery to an OpenTelemetry collector, accepts up to 20 entries. A name can have at most 128 characters, and no two names may differ only in case. A value must be printable ASCII, no longer than 4,096 characters, with no space at its start or end. All names and values combined must fit in 16,384 bytes.